**Preferring an unthreaded answer to an error**

Some applications would rather lose the smaller requests of a Claude message thread (beta) than have a turn fail because the request is unsupported on a thread. The SDK thread helper offers that trade through `continue_unthreaded`, a value of its `unsupported_request_behavior` creation option (names shown in Python form). With it, a `thread_unsupported_request` error leads the helper to proceed without `thread`. Without it, that error is delivered to your code. `thread_fingerprint_mismatch` is another error that reaches your code, so keep a handler for it.